Conciseness and consistency are two of the suggested success criteria for Claude's legal summaries. Conciseness means the legal document is reduced to its essential points while no important detail is lost. Consistency applies when several documents are being summarized, and it means Claude keeps the same structure and the same approach in every summary it produces for the set.